**`client.beta.userProfiles.eligibilityLists` in the Anthropic TypeScript SDK**

`client.beta.userProfiles.eligibilityLists` is the beta namespace that holds the eligibility list methods. Its `retrieve` method takes an eligibility list ID, sends GET /v1/user_profiles/eligibility_lists/{eligibility_list_id}, and returns one `BetaEligibilityList`. Its `list` method takes no ID, sends GET /v1/user_profiles/eligibility_lists, and returns a `BetaEligibilityListsPageCursor`. In the signatures below, `client` is the SDK client and `{ ...params }` stands for the request parameters object.

```ts
client.beta.userProfiles.eligibilityLists.retrieve(eligibilityListID, { ...params }) // -> BetaEligibilityList
client.beta.userProfiles.eligibilityLists.list({ ...params }) // -> BetaEligibilityListsPageCursor
```